**Claude Duet and the Gmail connector**

Claude Duet checks your connected apps every few hours, which makes it an exception to how the Gmail connector normally works. The Gmail connector is Claude's link to the email in your Google account, and outside Claude Duet, Claude searches that email only when your request calls for it.